`anthropic-ai/sdk` is the Composer package of the Anthropic PHP SDK. For Claude on Amazon Bedrock's `bedrock-runtime` endpoint, it is required alongside `aws/aws-sdk-php`:

```bash
composer require "anthropic-ai/sdk:<1.0" aws/aws-sdk-php
```

The `<1.0` constraint keeps the SDK on the last major version before API version `2026-10-21`. Claude models numbered 4.6 or lower don't support that API version on Bedrock, and requests sending it to them can return a 400 error.